A new Claude Agent SDK session runs on Claude Code's default model when nothing else has chosen one. Three inputs can make that choice: settings, the environment and the options object. Developers who want a fixed model, or a smaller one that makes an agent faster and cheaper, can give an alias or a full model name in code:

```typescript
const options = {
  model: "claude-sonnet-5",
};
```

The field is named `model` in both TypeScript and Python.